**`CompactBeforeNextTurn()` with a token threshold**

`CompactBeforeNextTurn()` on the Anthropic Go SDK's tool runner can be called from inside a `runner.All(ctx)` loop whenever a message reports more input tokens than a chosen threshold. Compaction replaces the message history with a summary and needs the `compact-2026-09-04` beta in `Betas`. A call made while handling the compaction response itself does nothing, so the check below doesn't compact twice.

```go
for message, err := range runner.All(ctx) {
	if err != nil {
		log.Fatal(err)
	}
	if message.Usage.InputTokens > 100_000 {
		runner.CompactBeforeNextTurn(anthropic.BetaCompactionConfigUnionParam{})
	}
}
```